A chat interface that shows an agent's activity live needs events delivered in real time over a connection that stays open. Claude Managed Agents provides this with Server-Sent Events (SSE): the connection is long-lived, and periodic heartbeats from the server keep it alive. The endpoint with this behavior is `GET /v1/sessions/{id}/events/stream`. Its path differs only by the `/stream` suffix from the paginated list endpoint, which returns immediately instead.